Every update that changes an agent in Claude Managed Agents (beta) yields a new version, which the server stores. A team that revises its agent's tool list can therefore choose which version its sessions use, moving forward to the revision or returning to the previous one with no deploy involved. The choice is expressed in the `agent` argument of Python's `client.beta.sessions.create`, through its `version` key:

```python
agent={"type": "agent", "id": agent.id, "version": agent.version}
```